An online shop for vintage sewing patterns has a function that fetches an envelope photo and the scanned instructions. So far it hands Claude only a typed summary, because the developer believed that tools could answer in words alone.

The tool runner, a beta feature of Anthropic's SDKs that executes tools when Claude calls them, allows multimodal results. A tool's result can be a string, or it can be content blocks of three kinds: text, image, or document. The photo suits an image block and the instructions suit a document block.

One condition applies. Which form a tool returns depends on the tool signature in the SDK being used, so the developer should check the signature for her language before changing the function. If the tool keeps returning a string, that string becomes one text content block.